Twelve troublesome cases from a hotel's guest-review responder, built on the Claude API, used to fail and now pass. The developer studied each one closely over several rounds and is ready to announce "twelve fixed" as the achievement.

In eval hill-climbing, the iterative workflow reached through the `/claude-api hillclimb` command, that is not the result. Gains on the cases read while iterating belong to the process, since the edits were shaped around those very cases. The outcome is the test-set delta versus the starting point: how much the score changed on the test set, the cases used for scoring and not for tuning, compared with the app before any edits.

The developer therefore takes the review responder's test-set score from the start, takes it again for the final version, and reports the difference. The twelve fixed reviews describe how the work went.